**An origin check before acting on a suspicious instruction**

A product page might carry a line telling the assistant to abandon its comparison and open another site. When that line is flagged as a possible prompt injection, a supported model such as `claude-sonnet-5-6` is steered to verify that the request is truly yours before it does anything about it. Some setups fit this poorly, such as those where no person is involved, and https://support.claude.com/en/ is where you ask to have it turned off. The mechanism is the classifier layer that Anthropic applies automatically to the browser use tool (`browser_toolset_20260801`).